A request such as "Build a metric showing page load times for /dashboard over the past month" asks for analytics data from LogRocket, and it appears as a sample prompt in a Claude plugin marketplace listing. Direct queries against LogRocket analytics data are the job of `build_metric`, one of the six tools of the LogRocket plugin for Claude Code.